"How to prepare for AI-driven code modernization projects," Anthropic's guide, says that understanding the current system is often a good first step in defining the target, the end state of the modernization. The method is to extract what the old code actually does and create an inventory of current behavior. With that inventory it is easy to decide whether parts should be changed or dropped, and so whether the project is a transform (behavior kept fixed across stacks) or a reimagine (a rebuild with modified behavior). The exercise also often reveals unknown business logic and edge cases.